**Staging only, nothing important on it. Surely an unrecognized cosign error on the MCP tunnel chart doesn't have to block me?**

It does block you. For MCP tunnels in Claude Enterprise, release verification with cosign is a gate: a Helm chart or container image that fails it must not be installed or run, and the rule carries no exception for test environments.

What happens next depends on the text that cosign printed. Two errors have fixes that you can try yourself: `tuf refresh failed` and `no signatures found`. Anything else goes to your Anthropic account team, so an error that you don't recognize belongs with them. `no signatures found` also goes to the account team if it persists after you've checked the cosign version, the address and the digest.